**Illustrations for a bedtime story app**

Ingrid's app writes personalized bedtime stories, and she wants each page to come with a fresh drawing of the child's pet dragon. Her app already calls Claude Opus 5.6 (`claude-opus-5-6`) through the Messages API, so she sends a sample sketch and asks for ten more in the same style.

Vision, the feature that lets Claude take images as input, covers understanding only. Claude Opus 5.6 can interpret and analyze the sketch, but it cannot generate, produce or create a picture, and it cannot edit or manipulate the one she sent. The drawings have to come from somewhere other than Claude.

Vision still has a job in her app. Ingrid can send a finished illustration as an `image` content block, follow it with the page's text, and ask whether the picture matches the scene described.